Participant-minutes are the billing unit for Zoom Video SDK, according to the minutes-calculation guide in the Zoom plugin of anthropics/knowledge-work-plugins. The guide defines the figure as the sum of each participant's session duration, so every person in a session adds their own time to the total. Its worked example is a Video SDK session that lasts 30 minutes with 4 participants, which comes to 120 participant-minutes.